Someone who has designs in Magic Patterns and wants to talk them over and revise them from within Claude can use a plugin built for that purpose. Discussing and iterating on those designs directly from Claude is the stated job of the Magic Patterns plugin, which appears in the Claude marketplace. Its listing is at claude.com/marketplace/plugins/magic-patterns.